Grace runs a small bakery and has no interest in programming. Her AI assistant gives decent advice about ordering supplies, but it knows nothing about her actual records, and every suggestion ends with her doing the steps herself. She asked her nephew what to look for in a better one.

He told her to look for support for the Model Context Protocol (MCP), an open-source standard for connecting AI applications to external systems. For end-users, MCP results in more capable AI applications or agents that can access user data and take actions on the user's behalf when necessary. That covers both of Grace's complaints: the assistant could draw on her data, and it could act for her. AI assistants like Claude and ChatGPT support MCP and can use it to connect to data sources such as local files and databases, as well as tools and workflows.